The coding use case on Anthropic's Claude in Microsoft Foundry page makes two claims. The first is that Anthropic's models "are at the forefront of coding, math, and reasoning skills." The second is that Claude can complete complex engineering tasks to solve problems that would typically take a full day of engineering work. Both are Anthropic's own statements, and the page ties neither to a specific Claude model version.